**Moving a Slack conversation with Claude into a fresh thread**

A conversation with Claude in a Slack thread can be carried on in a separate, new thread. Two conditions apply to the starting point: Claude has to be taking part in the thread already, and the thread has to sit in a public channel. When both hold, a person posts a reply in that thread that mentions Claude and gives the Claude Tag command for this job, `!fork`, followed by what Claude should do next.

```text
@Claude !fork list the remaining steps for this fix
```